**Q: I keep copying text out of Claude on my Android phone and pasting it into other apps. Is there a better way?**

Yes. Claude on Android can connect with your device's system apps, so you can act straight from a conversation without copy-paste. While you chat, it can draft messages and emails, create calendar events, set alarms and timers, and find locations, and it does this through the everyday apps already on your phone.

Ask for the outcome you want. "Draft a message to my study group about canceling tonight's session" produces a draft that you open in your messaging app, and "Schedule a team lunch for next Thursday at noon" adds an event to your calendar. The feature is supported on all Claude plans, although Team and Enterprise members can't access the location tool at this time.